**Q: We've run our docket in Clio for years. Would we have to move off it to use the legal-clinic plugin?**

No. The cold-start-interview skill in the legal-clinic plugin, part of Anthropic's claude-for-legal GitHub repository, states that it doesn't replace a clinic's existing case management. If your clinic uses Clio, the plugin works alongside it. A direct connection is less settled: the skill describes a Clio MCP integration, meaning a connector between the plugin and Clio, as "an open integration question" and points readers to the `.mcp.json` file.